**What are my options when the wait itself can't shrink much?**

*Our Claude API tasks just take time. What can make the wait easier on users?*

Three levers work on what people see while waiting:

1. Stream user-facing requests, so reading starts at the first visible output.
2. Fill the thinking phase, using the `display` field on the thinking configuration or a status line from your app.
3. Show long tool inputs as they stream, with eager input streaming on user-defined tools. Handle invalid JSON before running the tool, and keep early actions reversible.

All three change how long the wait feels more than how long it is. None is exempt from testing: run your eval as for any latency change, and measure time until anything is visible alongside time to first text and time to finish.